After a Model Context Protocol (MCP) server on version 2026-07-28 gives the client an `InputRequests` map, the client has to report a result for each request in it. The client reuses the server's identifiers: the result for the request under `capital_of_france` goes under the key `capital_of_france`. The map built this way, with matching keys and the client's results as values, is the `InputResponses` type.